Tomás maintains three Claude integrations for a logistics company: a remote MCP server listed in the Claude directory, a custom connector, and a local server packaged as a desktop extension. He opens the developer portal at claude.ai/directory/manage, finds a single entry, and wonders whether the other two were lost.

Nothing is missing. The submissions dashboard covers directory-listed remote MCP servers. Custom connectors and local servers packaged as desktop extensions don't appear there, so the one entry is what Tomás should expect.

The dashboard also shows only his own organization's submissions. When he looks for a partner company's directory connector to check its status, he won't find it in his dashboard.